A research notebook tool displays the words its assistant searched for, but its parser throws errors on pieces like `{"query` and on an empty string. The developer has been parsing each streamed piece as a complete JSON document.

In a streamed Claude Messages API response that uses the web search tool, the query is delivered in fragments. After the `server_tool_use` block (the search call) opens, `content_block_delta` events of type `input_json_delta` each carry a `partial_json` string, and the first may be empty:

```sse
event: content_block_delta
data: {"type":"content_block_delta","index":1,"delta":{"type":"input_json_delta","partial_json":""}}

event: content_block_delta
data: {"type":"content_block_delta","index":1,"delta":{"type":"input_json_delta","partial_json":"{\"query"}}
```

The fix is to append the `partial_json` strings in order and parse the joined text once the block's `content_block_stop` event arrives. By then the fragments form complete JSON such as `{"query": "weather NYC today"}`, from which the notebook can read the search terms.